`sso_provisioning_mode`, a row in the effective organization settings response of Anthropic's Compliance API, shows a configured SCIM (System for Cross-domain Identity Management) mode only while directory sync is enabled. `code_execution_network_egress_enabled` follows a comparable rule: whenever code execution is off, it reports `false`. Both rows behave this way because the endpoint returns the enforced state of an organization rather than its last-stored configuration.